Inside an agent's `multiagent` block in Claude Managed Agents (beta), the `workflows` setting controls whether dynamic workflows is on or off. Dynamic workflows is the feature that lets the agent write a workflow, which is a program that runs many agents and combines their results, and start runs of it. The C# and Go SDKs capitalize both names, so there the setting is `Workflows` and the block is `Multiagent`.